Covering several child organizations in Claude usage and cost reporting takes a key created at the level of their parent organization. For any Claude Enterprise organization, getting a key involves two steps in claude.ai, both done by the primary owner: switch on the Analytics API, then create the key. In both the parent case and the single-organization case, the beta Usage and Cost Analytics API expects the key to have the scope named `read:analytics`.